During a demo for a catering company, Amara's order assistant stopped cold. One of her functions raised an exception, the script crashed, and Claude never heard what had happened.

Tool use with Claude on Amazon Bedrock lets her report failures through the same structure as successes. Each `toolResult`, the part that carries a tool's outcome back to Claude, includes a status indicating success or error.

The Python helper `run_tools()` in Claude Academy's Amazon Bedrock course handles both cases gracefully. It calls `run_tool` inside a try block. When the call works, it puts `json.dumps` of the output into the `toolResult`. When the call fails, it puts the error text there instead. Either way, the outcome is wrapped in the JSON structure that Claude expects and is added to the conversation as usual:

```python
add_user_message(messages, run_tools(parts))
```

Amara wraps her own function calls in the same manner.